**Q: Quickest way to see the Anthropic Go SDK's OpenTelemetry spans in my terminal?**

Use the `stdouttrace` exporter, which writes every span to the console. Build a tracer provider around it, register that provider globally, register the trace context propagator, and then create the client:

```go
exporter, err := stdouttrace.New(stdouttrace.WithPrettyPrint())
if err != nil {
    panic(err)
}
provider := sdktrace.NewTracerProvider(sdktrace.WithSyncer(exporter))
defer provider.Shutdown(ctx)
otel.SetTracerProvider(provider)
otel.SetTextMapPropagator(propagation.TraceContext{})

client := anthropic.NewClient()
```

Run this setup before the first Claude API call you want to see. Keep the `SetTextMapPropagator` line even in a small test: OpenTelemetry for Go ships with no propagator registered, and without one the SDK omits the `traceparent` header, so spans from the Claude API can't join the trace.